A reader of the morning summary from Anthropic's legal plugin sees items needing action first, ranked by urgency under Urgent / Action Required. Next comes Contract Pipeline, divided into Awaiting Your Review, Pending Counterparty Response and Approaching Deadlines. New Requests (received since the last brief), Calendar Today, Team Activity and This Week's Deadlines follow, and Sources Not Available closes the report by naming anything unconnected or returning errors. These seven parts form the Daily Legal Brief template of the `/brief` skill in anthropics/knowledge-work-plugins.